**Q: Zoom Meeting SDK on Android is failing. Categories of failure to check?**

There are four, according to the Android Lifecycle Workflow guide in the partner-built Zoom plugin for Claude, found in Anthropic's knowledge-work-plugins repository. The guide calls these categories failure domains:

- Initialization errors are the first domain.
- Auth/signature mismatches are the second.
- Join/start parameter mismatches are the third.
- Device/media state mismatches are the fourth.

The first three names match consecutive steps in the guide's core sequence, which initializes the SDK, authenticates for SDK access and then sends the join or start request. The fourth domain concerns the device itself, and the guide lists permissions, audio route and camera availability under it.